**Q: I assume the dedupe command in anthropics/claude-code doesn't just list all of Bash as allowed. It names specific scripts, right?**

That's correct. The frontmatter of `.claude/commands/dedupe.md` (the settings block between `---` lines at the top of the file) names two scripts from the repository:

```
---
allowed-tools: Bash(./scripts/gh.sh:*), Bash(./scripts/comment-on-duplicates.sh:*)
description: Find duplicate GitHub issues
---
```

The first entry, `./scripts/gh.sh`, is the script that Claude uses to interact with GitHub, for example to view, list and search issues. The second, `./scripts/comment-on-duplicates.sh`, is the comment script that posts the duplicates Claude has found. No other tool appears in the `allowed-tools` line of the dedupe command.